**Q: Geometry problem full of circles and tangencies. What would math-olympiad's solvers reach for?**

A: Inversion is the move for that case. The solver heuristics file in Anthropic's math-olympiad plugin recommends inverting about a well-chosen center when there are many circles or tangencies, because circles through the center become lines and tangencies become simpler tangencies. Sometimes the inverted problem is trivial.

The file's other circle tool is power of a point. Given a point P and a circle, the product PA·PB is the same for every line through P that meets the circle at A and B. Solvers use that to turn ratios into equalities, or, as the file also puts it, to convert circles to products.